A market research agent stopped using server-side conversation storage an hour ago, because a web crawl was unfinished when its history was compacted. Full uploads have worked since, but the team wants small requests back and asks when switching is allowed.

The storage is a message thread, a Messages API beta with the header `message-threads-2026-08-12`. This agent sends the `compact_20260112` edit, in the one form a thread allows, and dropped `thread` because an async tool call was still running at a `compaction` block.

It should go on without `thread` until a later `compaction` block meets both conditions: the block has a summary, and no call is running at it. A block reached during another crawl doesn't qualify, and neither does one lacking a summary. Once a block passes both tests, start the next thread from that block alone, using a request with `"thread": {"type": "create"}`.